**Q: Upgrading off Claude Opus 4.5 to its recommended replacement. Is swapping the model ID enough, or will our requests need other edits?**

Check first whether any Messages API request ends with an `assistant` message that you wrote, known as a prefill. The recommended replacements for Claude Opus 4.5 and Claude Sonnet 4.5 don't accept prefills, so that message has to go, and `messages` should finish with a `user` message.

What takes its place depends on the job the prefill did:

- For JSON that follows a schema, use structured outputs.
- For some other output format, describe it in the system prompt (the `system` field).
- To remove a preamble, ask for a direct answer in the system prompt.

A system prompt instruction can't guarantee how the reply starts, so verify the text in your code.